**Locating the protocol template**

To open the right template, Claude needs its path, which may have the form `assets/[name].md` or may be one the user supplied. The clinical-trial-protocol skill in the anthropics/life-sciences GitHub repository keeps that path in the `protocol_template` field. A companion value, either `"directory"` or `"user_provided"`, records which kind of template it is, but it serves logging and debugging only; its field name is `template_source`. Both fields are read from `waypoints/intervention_metadata.json`.